**`cacheScope: "private"`**

`cacheScope: "private"` marks a Model Context Protocol (MCP) result as containing user-specific data, according to SEP-2549 (created 2026-04-09, Final). Only the requesting user's client MAY cache such a response. Shared caches, for example multi-tenant API gateways, MUST NOT serve the cached copy to a different user. The value is appropriate for `resources/read` results that depend on the authenticated user and for filtered list results that vary per user. The SEP documents the accepted design, while the current MCP specification is the authority on requirements.